AI Fluency for K-12 Educators is a Claude Academy course that came out of a partnership between two organizations: Anthropic and Teach For America. Anthropic did not produce it alone. Teach For America, a leadership development organization focused on education, worked as its partner and had a central part in shaping the material for teachers.